**Who gets checked when nothing has been scoped**

Before launch, a developer at a bike-share operator is estimating which staff will send traffic to her screening server. She also wonders what happens to uploads if the data team is exempted later.

With Inference hooks on Claude Enterprise, an AI security server returns allow or deny verdicts before Claude processes a request. The list of excluded roles starts empty. With no roles on it, every governed request is inspected, unless **Inspect** has been set to **Only selected roles**.

Exempting the data team reaches beyond prompts. If **Check files** is on (file checks are in beta), a member who is left out gets no file check either, and the organization's file size limit doesn't apply to that member. A member is left out only when assigned an excluded role and set to **Custom roles**.